**What happened during Tuesday afternoon's outage?**

After an internal integration broke on Tuesday, a site reliability engineer wants to see only the Claude organization activity from the few hours around the failure. Scrolling backward from today would take many pages.

The Claude Compliance API's `GET /v1/compliance/activities` endpoint filters by time through the `created_at` object. It has four optional fields, each an RFC 3339 date-time string such as `2025-03-04T13:00:00Z`:

- `gt` keeps activities created after the time.
- `gte` keeps activities created at or after the time.
- `lt` keeps activities created before the time.
- `lte` keeps activities created at or before the time.

For a window from 13:00 up to but not including 17:00, she sets `created_at.gte` to the start and `created_at.lt` to the end. Swapping `lt` for `lte` would also include anything stamped exactly at 17:00.